A meeting-notes company has been approved to offer its business customers controlled storage for the Claude prompts and responses retained on Amazon Bedrock. A developer assumes approval finished the job and is about to close the setup ticket.

Approval and enrollment are separate steps in becoming an Enterprise Frontier Safeguards (EFS) platform. Once Anthropic's review yields the status `eligible`, the company turns off EFS and Enterprise Data Controls for the account. It then enrolls the AWS account in the platform program with the AWS CLI:

```bash
aws bedrock put-trusted-access-program-account-enrollment \
  --program-identifier anthropic-efs-platform \
  --opt-in enabled \
  --region us-east-1
```

The identifier deserves a careful look. `anthropic-efs-platform` is the platform program and is set to `enabled`. The similar name `anthropic-efs` refers to EFS itself, which is set to `disabled` at the account level. With enrollment done, the developer moves on to buckets and keys for eligible customers.